`context_bar` is a Python helper in the Claude Cookbook's "Cost Optimization on the Claude API" notebook that visualizes context size per turn. It draws a solid bar for `seen`, the tokens the model saw, scaled against `full`. Passing `prev` adds the turn-over-turn token delta. The `cache_w` and `cache_r` arguments log how much of the turn was a cache write versus a cache read.

```python
def context_bar(label, seen, prev=None, cache_w=None, cache_r=None, *, full=180_000, width=44):
    solid = min(width, round(seen / full * width))
    bar = "█" * solid
```